**Q: Since adding async tools to my Claude agent, tool result clearing seems to fire on nearly every turn and I lose the prompt cache each time. Why, and what's the fix?**

The context editing edit `clear_tool_uses_20250919` uses an `input_tokens` trigger by default. It never removes an async call or its results, so those results can keep your prompt over the trigger. Once that happens, each new ordinary tool result can cause the edit to clear an older one, and every such clearing invalidates the prompt cache.

Set `clear_at_least` on the edit so that it clears in larger batches. That replaces the pattern of removing one older result at a time, with an invalidation on each removal, in your Messages API requests.